The CTO of a company with thirty years of code across many repositories is about to approve Claude Code for all developers. He asks what the organizations that succeeded had in common.

Anthropic reported three patterns that appeared consistently in the large-codebase Claude Code deployments it observed, in its May 14, 2026 article "How Claude Code works in large codebases." The first is making the codebase navigable at scale, so Claude can find the right context. The second is actively maintaining CLAUDE.md files, the context files Claude reads automatically each session, as model intelligence evolves. The third is assigning ownership for Claude Code management and adoption, since technical configuration alone doesn't drive adoption.

Anthropic adds a condition: the right configuration still depends heavily on how a given codebase is structured. The CTO can treat the three patterns as a starting point and adapt them to his repositories.